An iOS developer building a remote-inspection app for a construction firm needs the app to know where to ask for its short-lived Zoom video token, and she wonders whether to look for that address in Zoom Marketplace. She will not find it there. In the Video SDK environment variable reference of the Zoom plugin, a partner-built Claude plugin in Anthropic's knowledge-work-plugins repository, `VIDEO_SDK_TOKEN_ENDPOINT` is a required variable holding the URL that clients call to fetch a short-lived Video SDK token. Its value comes from the developer's own backend deployment config, and the token it returns is generated server-side. She asks the colleague who deploys the backend for the URL and sets it:

```bash
VIDEO_SDK_TOKEN_ENDPOINT="your_token_endpoint_url"
```

The Marketplace App Credentials page supplies `ZOOM_VIDEO_SDK_KEY` and `ZOOM_VIDEO_SDK_SECRET` instead.